One execution container is shared by both tools when a `_20260209` or later Claude web search or web fetch tool performs dynamic filtering, its code-based filtering of search results. The Claude API sets up code execution automatically at that point, so the developer's `tools` array can leave it out. Developers who want to list it explicitly have to watch the version, since an older one paired with these web tools is refused. The acceptable choices are `code_execution_20260120` and anything newer.